A plugin that loads its own code inside Claude Code is called a mod. The Claude marketplace listing applies that label to a plugin for restyling Claude Code in the Claude desktop app with themes or a personal design. The plugin carrying this label is Modify Your Claude Code Desktop by MakeBox, and anyone adding it should know that it brings its own code into Claude Code.